A verified organization runs a code-review bot for several business units, each on a different cloud. The developer has drafted a configuration file with a separate, still blank, model name for every platform.

For Claude Mythos 5.1, four platforms share a single model ID, the string that identifies the model:

| Platform | Model ID |
| :--- | :--- |
| Claude API | `claude-mythos-5-1` |
| Microsoft Foundry | `claude-mythos-5-1` |
| Claude Models on Google Cloud (Google managed) | `claude-mythos-5-1` |
| Claude Models on Google Cloud (Anthropic managed) | `claude-mythos-5-1` |

The developer can fill these four entries with one constant. Amazon Bedrock is the exception and needs its own prefixed IDs: `anthropic.claude-mythos-5-1` on Amazon Bedrock and `global.anthropic.claude-mythos-5-1` on Amazon Bedrock (bedrock-runtime). Wherever the bot runs, Claude Mythos 5.1 is available only to organizations verified through Anthropic's verification programs.